In January an architecture studio paid a full year of insurance in one lump, and office manager Sunita does not want January to carry the whole cost. The journal-entry-prep skill in Anthropic's finance plugin treats such a payment as a prepaid expense, to be amortized over its benefit period, meaning the cost is spread across the time the studio benefits from it. The typical amortization entry debits an expense account, such as insurance, software or rent, and credits prepaid expense. Sunita's policy falls in the first of the common categories that the skill lists: insurance premiums, typically 12-month policies. The others are software licenses and subscriptions, prepaid rent if applicable under lease terms, prepaid maintenance contracts, and conference and event deposits. The studio's annual design-software subscription and its deposit for a trade conference would fit those categories too.